`HttpRequest` objects that you construct yourself are the ones affected by the base URL requirement in the Claude API Java SDK release for API version `2026-10-21`. A typical case is a test of an interceptor. Without a base URL, `build()` throws an `IllegalStateException`, so set one:

```java
HttpRequest request = HttpRequest.builder()
    .method(HttpMethod.GET)
    .baseUrl("https://api.anthropic.com")
    .build();
```

Requests built by the SDK already had a base URL, so they meet the requirement as they are.